A consultant is scoping a port for a client's billing engine. Two unknowns dominate his quote: can the design carry over as it is, and how long will it take to check the new code?

Two of the three calls in the feasibility prompt of Anthropic's Claude Code Migration Kit (`prompts/00-feasibility.md`) cover these. The structure-preserving-or-redesign call asks whether the architecture translates one-to-one into the idiomatic target language or whether the move demands restructuring. The kit defaults to structure-preserving migrations, meaning the same architecture and data structures in a new language.

The verification-cost call has Claude time the current build and typecheck as the baseline, then state the scaling assumption behind its estimate for the target language. Both calls end in a committed line naming the files that forced them.